# How to submit an MCP server to the Claude Connectors Directory

The Connectors Directory is the catalog of MCP (Model Context Protocol) servers that work across claude.ai, Claude Desktop, Claude Mobile, Claude Code, and Cowork. An organization that has built an MCP server can submit it for review and inclusion.

## Check who should submit

Submission is open to anyone on a paid Claude plan. Team and Enterprise plans narrow this: there, an Owner does the submitting. Role and organization requirements apply, so confirm that you meet them before you start.

## Follow the three steps

1. **Review the submission guidelines.** Read them first.
2. **Meet the standards.** Make sure that the server satisfies the security and compatibility standards.
3. **Submit in the developer portal.** The portal is at [claude.ai/directory/manage](https://claude.ai/directory/manage).

Submitting sends the server for review. Every connector in the directory is subject to the Anthropic Software Directory Policy and the Anthropic Software Directory Terms.

## Return after publication

Keep the portal address, because it stays useful once the server is published. The dashboard that you submitted through, at claude.ai/directory/manage, then shows your server's health and its usage.